A deleted chat message in the Zoom Video SDK for Linux is reported with `const zchar_t* msgID` and a `ZoomVideoSDKChatMessageDeleteType deleteBy`, through `onChatMsgDeleteNotification`. New messages arrive as an `IZoomVideoSDKChatMessage*` through `onChatNewMessageNotify`, and privilege changes as a `ZoomVideoSDKChatPrivilegeType` through `onChatPrivilegeChanged`. Ahead of those arguments, all three pass the chat messaging helper, `IZoomVideoSDKChatHelper*`. The Zoom plugin's Linux API reference in anthropics/knowledge-work-plugins lists them as the chat group of the callback interface `IZoomVideoSDKDelegate`.

```cpp
virtual void onChatMsgDeleteNotification(IZoomVideoSDKChatHelper* pChatHelper,
                                        const zchar_t* msgID,
                                        ZoomVideoSDKChatMessageDeleteType deleteBy) = 0;
```